High, medium or low: each revenue growth lever in a post-acquisition plan, such as cross-selling or new market entry, gets one of these confidence ratings. Alongside that rating, Claude is instructed to note how much investment the lever needs, how long it takes to have an impact, its dollar effect on revenue, and both its current and target state. These per-lever requirements come from value-creation-plan, the private equity skill in Anthropic's anthropics/financial-services GitHub repository.